In a busy Slack channel, Claude may quit volunteering answers with no notice at all, even though nobody changed a setting. The explanation can be message volume: after many messages accumulate following its most recent post, Claude Tag is no longer reading the channel, so it has nothing to respond to on its own. The remedy is a single @Claude mention, which makes Claude Tag resume reading.